**Q: Our team has its own way of doing nearly everything: email templates, meeting notes, how tickets get written. What in Claude would let us capture that?**

Custom skills fit this need. A skill is a folder of instructions, scripts, and resources that Claude loads when relevant, and a custom skill is one that you or your organization creates for specialized, domain-specific workflows. Custom skills could let Claude:

- Apply brand style guidelines to documents and presentations.
- Generate communications that follow company email templates.
- Structure meeting notes in company-specific formats.
- Create tasks in JIRA, Asana, or Linear following team conventions.
- Run company-specific data analysis workflows.
- Automate personal workflows and match your work style.

Code execution must be enabled for skills to work.